`claude-fable-5-2-fast` is the deployment that provides fast mode for Claude Fable 5.2 in Claude in Microsoft Foundry, for deployments hosted on Anthropic. Requests sent to it leave out `speed: "fast"`. Foundry is the exception: elsewhere, Messages API requests keep `speed: "fast"` if fast mode is listed as available for the model on that platform or hosting option, and drop it if not. Claude Managed Agents must drop it as well. The `fast-mode-2026-02-01` beta header is unnecessary, although Claude API requests that still include it continue to work.